A policy analyst keeps notes about his job and employer in a file in his home folder. He is surprised when the setup asks for his role anyway instead of filling it in from those notes.

This is intended. The `cold-start-interview` skill of the `regulatory-legal` plugin in anthropics/claude-for-legal tells Claude not to read the user's home-directory `~/CLAUDE.md`, `~/user.md` or other personal memory to pre-populate the interview. The skill allows two kinds of input only: the user's typed answers, and documents the user points at or pastes in.

If the analyst wants his notes used, he can paste the relevant text into the conversation while running `/regulatory-legal:cold-start-interview`, or type a short answer himself. Otherwise the interview proceeds without what those personal files say.